**Q: Before writing tests for refusal handling, I'd like to see what correct behavior looks like. Do Claude Platform's examples show outcomes, or only code?**

They show outcomes too. Claude Platform's refusals and fallback examples present refusal handling in use, each with a sample and its result. Four situations are covered. One is retrying a refused request on another model from your own code. Another is streaming a response with server-side fallback, where a different model takes over. A third is recovering when the API rejects the credit token on a fallback credit retry. The last is finding refused requests in a batch's results and resending them to another model in a second batch.